The clinical trials MCP server is a required prerequisite of the clinical-trial-protocol-skill in Anthropic's anthropics/healthcare repository. It supplies the tools `search_clinical_trials` and `get_trial_details`. There are two ways to install it: drag and drop its `.mcpb` file into Claude Desktop, or configure it manually in Claude Desktop settings. Step 1 of the skill automatically tests MCP connectivity at startup.